A sales assistant reaches a company's customer records through an MCP server and also uses a container. After moving to sending only new messages each turn, its developer stripped the server settings and the container from follow-up requests, expecting the API to remember them from the first one.

Message threads (beta, header `message-threads-2026-08-12`) on the Claude Messages API hold the conversation for a short time, but they do not store MCP server URLs, MCP tokens or the container `id`. The assistant must send `mcp_servers` and `container` on every request that uses them, continue requests included.

`mcp_servers` has to keep the same value throughout the thread, with one exception: each server's authorization token may change between turns, so a refreshed token needs no new thread. The `skills` in `container` must also stay the same on every request.